Which certificate authority (CA) fingerprints are safe to revoke after one cluster or host leaves a Claude Enterprise MCP tunnel? Start with the departing install's fingerprints. Cross off any that you recorded for an install or added host that remains, then any new CA that one of those has yet to move to. A mistake here breaks requests at once on installs using that CA. Hand what is left to an Owner for matching and revoking under **Certificates**.